Each month a reconciliation analyst confirms a handful of mismatches between records, and each month the colleague writing the close narrative asks him to send them over so they get mentioned. As both jobs move to automated agents, he wonders whether his confirmed items will still reach the write-up.

Anthropic's repository anthropics/financial-services defines a handoff for this. The Month-End Closer managed-agent template, which handles accruals, roll-forwards and variance commentary, receives `handoff_request` events from the `gl-reconciler` agent. Those events carry verified breaks, the mismatches that reconciliation has confirmed, and Month-End Closer folds them into close commentary.

The direction is specific: `gl-reconciler` is the sender and Month-End Closer is the receiver. The breaks it receives are described as verified, and their stated destination is the commentary. The template's journal entry drafts remain staged and are not posted to the general ledger.